**I've done DNS logins to the MCP Registry with Azure Key Vault before. For HTTP auth, do I paste that same "IN TXT" line into the hosted file?**

No, the HTTP file contains only the proof record, without the domain and `IN TXT` wrapper. Get it by attempting an HTTP login with your Key Vault key:

```bash
mcp-publisher login http azure-key-vault --domain="${MY_DOMAIN}" --vault "${MY_KEY_VAULT}" --key "${MY_KEY_NAME}"
```

The first run displays an "Expected proof record" of the form `v=MCPv1; k=ecdsap384; p=${PUBLIC_KEY}`, matching the ECDSA P-384 key in the vault. Copy it into `./mcp-registry-auth` and serve that file at `/.well-known/mcp-registry-auth` on your domain. When it is hosted, run the same `mcp-publisher` command again to complete the login. The official MCP Registry is currently in preview.